To be able to find a Slack channel again after its Claude Tag API identifier changes, an integration needs a key other than the `slch_` or `slws_` value, since removal or replacement leaves those returning `404`. The key to use is Slack's own IDs. A channel object's JSON carries them in `slack`, as `workspace_id` and `channel_id`, and filtering a list request by them yields the current ID. The Claude Tag API is a beta available only to Claude Enterprise organizations.